Before every release, Viktor, a QA engineer, repeats the same three chores. He looks up which repositories exist, pulls down a package from one of them, and checks that package for known security problems. He would prefer to ask for all three at once.

The JFrog plugin for Claude Code lets users orchestrate multi-step workflows, so a chain of tasks can go into one prompt. The example in its listing is the same as Viktor's routine:

"Show me available repositories, download package-name from repo-name, and check it for vulnerabilities."

Viktor replaces package-name and repo-name with his own values. The request combines listing repositories, downloading a package and vulnerability scanning, which is one of the plugin's key capabilities. It works once the plugin is installed and authenticated, after which Claude Code accepts natural language and relevant requests are routed through JFrog for action.